**Q: Just checking before I add this to our config: the `anthropic_beta_tunnel` data source doesn't make Terraform store the tunnel's token, does it?**

That's right, it doesn't. In the Anthropic Terraform provider (`anthropics/anthropic`), `anthropic_beta_tunnel` represents an MCP tunnel, which lets Anthropic reach MCP servers in a private network. The tunnel's token is not one of the data source's attributes, so Terraform does not store it. The read-only attributes are `archived_at`, `created_at`, `display_name`, `domain` and `id`. This also means that you cannot reference the token from the data source in your configuration. When you need it, get it from the Console or the API.